**Standards Track SEPs and the conformance requirement**

A Standards Track Specification Enhancement Proposal (SEP) for the Model Context Protocol (MCP) needs a conformance scenario to reach Final status when it has observable protocol behavior. SEPs are the proposals through which the protocol itself is changed. The requirement carries two conditions: the SEP is on the Standards Track, and its protocol behavior can be observed. Conformance scenarios are kept at https://github.com/modelcontextprotocol/conformance.